Some Claude Code plugins exist to deliver skills and nothing else. Such a plugin needs its manifest plus one folder per skill under `skills/`, and each folder carries a separate `SKILL.md`. For two skills the files are:

```
my-plugin/.claude-plugin/plugin.json
my-plugin/skills/skill-one/SKILL.md
my-plugin/skills/skill-two/SKILL.md
```

In the plugin-structure skill, published in the plugin-dev plugin of Anthropic's claude-plugins-official repository, this arrangement is called the skill-focused plugin.